A member can alter the access level on an email invitation that shares a Claude artifact with someone outside the organization, either before the recipient accepts or afterward. Both cases produce the same kind of entry in Anthropic's Compliance API feed, served by `GET /v1/compliance/activities`. The entry sits in the organization that the artifact's owner belongs to and credits the change to that member as actor. Its activity type is `claude_artifact_invite_role_updated`.